After an afternoon refining a regulatory brief in Claude Cowork, a lawyer at a device maker finally has it covering the right jurisdictions in the team's memo format. She doesn't want to repeat that conversation, and she wants product, privacy and compliance colleagues to get the same layout.

A custom skill captures the work. Having told Claude her own rules for the task, she writes:

```
Make what we've done in this task so far into a skill called /applicability-brief.
```

She reviews the skill and saves it if Claude hasn't already. From then on `/applicability-brief` runs with her jurisdictions and memo format. She can share it with teammates, so everyone reads the same brief and the action table follows the same structure whenever a rule drops.